Tomasz is the only product manager at a logistics startup, so specs, roadmaps, interview notes and competitor tracking all land on him. He has been retyping long instructions to Claude for each of these jobs.

The Product Management plugin for Claude Cowork covers this range of work. It helps write feature specs, plan roadmaps and synthesize user research, and it helps keep stakeholders updated and stay ahead of the competitive landscape. It ships with `/metrics-review` and other analysis skills as a starting point, and Tomasz can add it to Cowork.

If an admin manages plugins and Product Management is not available to him yet, he can skip it for metrics work. A plain prompt asking Claude to find the anomaly in the activation funnel, segment to the driver, and write the narrative works without the plugin.